**Q: Can you give me a rundown of the everyday Zoom Classic scopes? I also need the one for a chat bot.**

For Team Chat bot access, the scope is `imchat:bot`. The OAuth skill of the partner-built Zoom plugin, in Anthropic's knowledge-work-plugins repository, lists it among these common Classic scopes:

```
meeting:read               # View own meetings
meeting:write              # Create/edit own meetings
meeting:write:admin        # Manage all account meetings

user:read                  # View own profile
user:write:admin           # Manage account users

recording:read             # View own recordings
recording:write:admin      # Manage account recordings

webinar:read               # View own webinars
webinar:write:admin        # Manage account webinars

imchat:bot                 # Team Chat bot access
```

The four `:read` scopes let the app view the user's own meetings, profile, recordings and webinars, and `meeting:write` lets it create or edit the user's own meetings. The four that end in `:write:admin` manage the account's meetings, users, recordings and webinars.